**Worked Example: One Round of Review with the dot. Plugin**

Suppose a designer has made a landing page as a Claude artifact and wants comments from two colleagues. The steps below follow what the marketplace listing for dot., a feedback plugin for Claude, says the plugin does.

1. **Request a link.** In the conversation, the designer says "add dot. feedback to my artifact". The listing states that Claude responds by creating a shareable review link. The dot. tool for making such links is `create_review_link`.
2. **Share it.** The designer passes the link to both colleagues. Each of them can click anywhere on the page to leave pinned comments, which are notes placed at the point of the click.
3. **Read the comments.** Without leaving the conversation, the designer asks Claude to check the feedback. dot. supplies the `get_feedback` tool for this request.
4. **Look across projects.** If the designer wants to see their projects, they ask Claude to list them, which is the job of the third tool, `list_projects`.

Those three tools, `create_review_link`, `get_feedback` and `list_projects`, are the full set that the listing names for dot.

The landing page in this example did not have to be a Claude artifact. The dot. listing says the plugin also works with Vercel previews, Lovable, v0 or any URL, so a page from one of those places could be put up for review as well.